Bash sandboxing in Claude Code hides the saved credentials of tools such as `aws`, `gcloud`, `az`, and `vault` by default. As a result, these commands can report missing credentials inside the sandbox even though you're logged in. Logging in again doesn't help, because the credentials exist and are only hidden from sandboxed commands. The same cause can make `gcloud` fail on macOS with the message `gcloud failed to load`.